**Quick probes in the Zoom Scribe runbook**

The quick probes are short tests listed in the Scribe runbook of the partner-built Zoom plugin for Claude for checking a Zoom Scribe integration. JWT generation should work locally. A call to the endpoint below should succeed with a known small file:

```
POST /aiservices/scribe/transcribe
```

Submitting a batch should return `201` with a `job_id`. Webhook signature verification should work with the configured secret.